Blocks for adding and removing tools reached Anthropic's Ruby SDK on 2026-07-24, when version 1.59.0 introduced them alongside events of the type `tool_change`. The beta value for changing tools mid-conversation came in the next release, version 1.60.0, on 2026-08-06. Ruby code refers to that beta by the name `mid-conversation-tool-changes-2026-07-01`.